**Q: What kinds of SLO can I define through the Datadog API, and how do I express a 99.9 target over 30 days?**

A Datadog SLO has one of three `type` values: `metric`, `monitor` or `time_slice`. The target goes in the thresholds, an array of objects. The example in the datadog-api skill of Anthropic's claude-tag-plugins repository matches your case:

```json
[{"timeframe":"30d","target":99.9,"warning":99.95}]
```

Here `timeframe` is `30d`, `target` is 99.9 and `warning` is 99.95. Create the SLO with `POST /api/v1/slo`. Afterwards, `PUT /api/v1/slo/{id}` updates it and `DELETE /api/v1/slo/{id}` deletes it.